**Q: Which types should I hint on a middleware closure for the Anthropic PHP client, and do I pass the closure directly or wrapped in something? It's for a key that isn't scoped to one workspace.**

Use the `Psr\Http\Message` interfaces. In the Claude API PHP SDK, a middleware receives a `RequestInterface` and a `callable $next`, and returns a `ResponseInterface`. Register it inside an array under the `'middleware'` key of `requestOptions:`, even when there is only one:

```php
use Anthropic\Client;
use Psr\Http\Message\RequestInterface;
use Psr\Http\Message\ResponseInterface;

$workspaceMiddleware = function (RequestInterface $request, callable $next): ResponseInterface {
    if (!$request->hasHeader('anthropic-workspace-id')) {
        $request = $request->withHeader('anthropic-workspace-id', 'wrkspc_...');
    }

    return $next($request);
};

$client = new Client(requestOptions: ['middleware' => [$workspaceMiddleware]]);
```

The `hasHeader()` check adds `anthropic-workspace-id` only when the request lacks it, and `return $next($request);` passes the request on. Replace `wrkspc_...` with your workspace ID.